**Q: My `zoom` handler works, but it's never called. Is there a flag that forces Claude Opus 5.5 to use it?**

Change the question you ask. In `computer_toolset_20260801`, `zoom` is enabled by default, so unless you withheld it, it is already available. Claude Opus 5.5 uses it to inspect a region at full resolution when asked about small text or specific UI elements that it can't read at the screenshot's default resolution.

A request about the whole screen gives it less reason to zoom, so point at one region or element.

- Broad: "Describe the browser window."
- Specific: "What is the title of the third browser tab?"

Status-bar text, sidebar file names and button labels are similar targets.